**Specification: cache diagnostics support in an internal Claude API client wrapper**

*Scope.* Cache diagnostics is an opt-in Claude API feature, present on some platforms, that compares a request with the previous one on the server and says where their prompts diverged. It replaces logging and diffing payloads. These requirements apply wherever the platform has it.

**Sending**

1. The wrapper must attach a `diagnostics` object to every request in a conversation, not to a sample of them.
2. On the opening request, `previous_message_id` must be `null`.
3. From the second request on, `previous_message_id` must be the `id` of the response just before it, so the wrapper stores that `id` per conversation.

**Reading**

4. When `diagnostics.cache_miss_reason.type` names a location (model, system, tools or message history), the wrapper must log it as the place where the two requests diverged.
5. The types `previous_message_not_found` and `unavailable` must be logged as "not compared". Neither says anything about whether the prompt changed.
6. For `previous_message_not_found`, the log line should list the typical causes: the earlier request carried no `diagnostics` object, it ran in a different workspace, or it is too old.
7. `diagnostics: null` must be logged as "no divergence before the last breakpoint", where a breakpoint is a `cache_control` marker. It must not be counted as a cache hit. Hits are read from `usage.cache_read_input_tokens`, the tokens served from cache.
8. `{"cache_miss_reason": null}` must be logged as "comparison not ready", and the wrapper should look at the following turn for an answer.

**Tests.** Requirements 7 and 8 need separate test cases, since a handler that treats both nulls alike will mislabel one of them.